An evaluation analyst reads that a nonprofit erases its chat tool's conversations after a week. His job is measuring outcomes, so he wonders how that organization can tell whether the tool helps anyone.

The case is Ask Aya, the AI support tool that the National Domestic Workers Alliance (NDWA) built on Claude. NDWA deletes user conversation data after seven days. Laura Liibbe, its senior director of product, acknowledged to Anthropic that for a nonprofit, losing that data can be significant for any kind of impact analysis. She said NDWA has had to get creative in two ways: it anonymizes and aggregates conversations, and it does weekly monitoring to pull out themes and key impact indicators. Liibbe's judgment on the tradeoff was that "it's worth it to protect workers' data."